**An archived workspace still shows on a telemetry destination's list**

Finding an archived workspace among a telemetry destination's entries is normal in the Claude API. Archived workspaces aren't filtered out of the workspace list, so code that counts or displays the entries should allow for them. This applies to `GET /v1/organizations/telemetry_destinations/{destination_id}/workspaces`, the request that returns the workspaces on one destination's list and is called List Telemetry Destination Workspaces.